`/ai-governance-legal:matter-workspace` is the command for the matter-workspace skill in the ai-governance-legal plugin of Anthropic's claude-for-legal repository. It takes five subcommands, where a slug is a matter's short identifier:

- `new <slug>` creates a workspace, runs a short intake and writes `matter.md`.
- `list` shows matters with their status and active flag.
- `switch <slug>` sets the active matter.
- `close <slug>` archives a matter.
- `none` detaches from any active matter, so work happens at practice level only.

The argument hint is `<new | list | switch | close | none> [slug]`.